**Need the exact `kubectl` line for tunnel client diagnostics**

*Claude Enterprise MCP tunnel, Helm, client not connecting. Full command? I assume any pod will do.*

Not any pod: pick one that isn't Ready and put its name in place of `<pod>`.

```bash
kubectl -n mcp-tunnel exec <pod> -c tunnel-client -- \
  /tunnel-client doctor --config /etc/tunnel-client/config/tunnel-client-config.yaml
```

This runs `doctor`, the tunnel client's built-in connection check, in the `tunnel-client` container. Look at the pod's status first. When it is something other than `Running`, leave `doctor` aside and use the fixes for a rollout that doesn't finish, which are matched to the status. If your install has a different install name, use it wherever `mcp-tunnel` appears.